The customer-inquiry-intake skill in the Claude for Manufacturing plugin defines an RFQ (request for quotation) as a customer asking "what would this cost, and when could I have it?" It states that make-to-order manufacturing has no standard format for these requests. As a result, the skill says, the estimator's first job never changes: extract the specs, quantities, dates and terms into a consistent shape and work out what is missing. It calls that extraction mechanical and high-volume, and says the most expensive person in the department currently does it.